**Code review: a shell script that runs a Claude Code `/goal`**

```bash
export CLAUDE_CODE_GOAL_CHECKIN_MINUTES=0
export ANTHROPIC_DEFAULT_HAIKU_MODEL="$EVAL_MODEL"

claude -p "/goal CHANGELOG.md has an entry for every PR merged this week" --permission-mode auto
```

The script runs a goal, a completion condition that an evaluator model checks after each turn, in one non-interactive invocation.

**Line 1.** A value of `0` switches off check-ins, the messages that ask Claude to inspect background tasks and fix or stop stuck ones (Claude Code v2.1.234 or later). It disables the goal's automatic retries too. Those retries apply to interactive sessions on v2.1.269 or later, so copying this line into a shared shell profile would take them away there. If the aim is only fewer check-ins, use a number above the default of 30, such as `60`. That value replaces the first interval, and the later intervals scale with it.

Check-ins are already limited in this mode. With `-p`, Claude Code delivers a due check-in only at the end of a turn that finishes while background work is still running. It never starts an idle turn for one.

**Line 2.** This does move goal evaluation to another model, but its reach is wider than the script's author may expect. Claude Code reads the variable wherever it uses the small fast model. The `haiku` alias will resolve to `$EVAL_MODEL`, and session title generation and some other background tasks will run on it.

**Provider and cost.** The evaluator uses the provider that the session is configured for. Please account for its tokens in the job's cost estimate, since evaluation is billed on top of what the main turns spend.